**Q: I liked the ARIA factory-maintenance project from the Built with Opus 4.7 hackathon, but I figured Idriss Benguezzou was shelving the work once the prizes were handed out. Is that right?**

That isn't what he planned. As reported in Anthropic's June 15, 2026 article on the winners, Benguezzou intended to fold three parts of ARIA (Adaptive Runtime Intelligence) into his own industrial IoT platform: its agent architecture, its KB schema and its signal pipeline. He also planned to put his credits toward more building and experimentation. Benguezzou, a French industrial-software engineer with a Master's in data/AI, built ARIA with Adam Hnaien and handled its threshold evaluation, KB schema and anomaly detection during the hackathon. The project won the Best Use of Claude Managed Agents prize.